**No login screen, or the gateway sign-in screen: both can mean success**

A Claude Code session that opens directly, with no login screen, is the expected result after an administrator distributes LLM gateway configuration to a developer machine. Organizations that let developers authenticate to the gateway with company accounts, which requires Claude Code v2.1.347 or later, should expect something different. A screen does appear for them in first-run setup, and also on running `/login`. Its title is **Sign in to your organization's gateway**, and it is the normal behavior for company sign-in.